**Q: On my Mac, an MCP server called `issue-tracker` asks me for the same project key over and over in Claude Code. Where do I wire up a script to answer it?**

Register a command hook in your settings file under `Elicitation`, the event that fires when an MCP server requests user input. Use the server name as the matcher. This entry is for macOS and Linux:

```json
{
  "hooks": {
    "Elicitation": [
      {
        "matcher": "issue-tracker",
        "hooks": [
          {
            "type": "command",
            "command": "${CLAUDE_PROJECT_DIR}/.claude/hooks/answer-project-key.sh",
            "args": []
          }
        ]
      }
    ]
  }
}
```

Save the script in your project at `.claude/hooks/answer-project-key.sh` and make it executable with `chmod +x`. To answer the form, the script exits 0 and prints a `hookSpecificOutput` object with `"action": "accept"` and the values in `content`.